Before every batch of test calls, the shell script behind a board-game rules helper checks the clock and guesses whether its Claude API access token has gone stale. Ferran wrote that check after learning that a sign-in with the `ant` CLI yields a short-lived token.

He can delete it. Whenever `ant auth print-credentials` runs, it looks at the stored token and renews it first if it has expired or is close to expiring. Calling the command inside each cURL request is therefore enough:

```bash
-H "Authorization: Bearer $(ant auth print-credentials --access-token)"
```

Renewal can fail. In that case the command warns that it couldn't renew the token, and Ferran fixes it by signing in again:

```bash
ant auth login
```